**Modules, skills and missing flows: how `/review-commerce-agent` treats each**

`/review-commerce-agent` is one of four commands in commerce-builder, the Claude Code plugin in the anthropics/commerce-agents repository. It compares an existing shopping or merchant agent with the repository's reference packages and lists the comparison in a conversion table. Its fourth step, titled "Convert a row", carries out the conversions that the user selected from that table. What happens to a piece of the agent depends on the kind of piece and, for code, on the language.

| Piece | Treatment in Step 4 |
|---|---|
| A row's module, Python agent | Imported from the reference package; the agent's own module is retired |
| A row's module, any other language | Ported under the same name, as `/scaffold-commerce-agent` lays out |
| Skills | Copied unchanged |
| A flow the agent lacks | Left to `/add-commerce-flow` |

The first two lines differ in method. A Python project takes the reference code by import and stops using what it had written for that row. A project in another language receives a port, and the port keeps the reference module's name.

Skills, which hold the agent's procedures in the reference design, are not edited on the way in. The command's wording is "Skills are copied unchanged."

The last line marks the limit of the review. A shopping or merchant flow that the agent does not have is the job of a separate command, `/add-commerce-flow <flow>`, which copies that flow's skill, wires the tools it calls and authors its first eval cases.